**I'm planning a live preview that renders tool arguments as they arrive. The tool uses `strict: true`, and we run Claude Opus 5.6 and Claude Sonnet 5.6. Can I count on incremental chunks?**

Not for that tool. `eager_input_streaming: true` normally turns off the Claude API's buffering so that `input_json_delta` fragments stream as they are generated. On Claude Opus 5.6 and Claude Sonnet 5.6, however, a tool that sets both fields is still checked:

```json
"strict": true,
"eager_input_streaming": true
```

Because of that check, the tool's input can arrive all at once at the end. Build the preview so that it copes with a quiet stretch followed by the complete input, and don't treat progressive delivery as guaranteed on those two models while `strict: true` is set.